**Q: Python, Claude Managed Agents. Exact create call for an agent that farms out work to itself?**

Pass a `multiagent` argument of type `multiagent_20261001` to `client.beta.agents.create(...)`, next to the usual fields. `{"type": "self"}` goes in `subagents.predefined_agents`, the roster of agents it may delegate to.

```python
agent = client.beta.agents.create(
    name="Research assistant",
    description="Researches a question end to end.",
    model="claude-opus-5-6",
    system="Delegate each independent sub-question to a copy of yourself, then verify and combine the reports. When a request needs dozens of sources read, start a workflow run.",
    tools=[{"type": "agent_toolset_20260401",
            "default_config": {"permission_policy": {"type": "auto"}},
            "configs": [{"name": n, "enabled": True} for n in ("web_fetch", "web_search")]}],
    multiagent={"type": "multiagent_20261001",
                "subagents": {"type": "enabled", "predefined_agents": [{"type": "self"}]},
                "workflows": {"type": "enabled"}},
)
```

The block also enables dynamic workflows, for work with many pieces. Managed Agents is in beta. The SDK sets the `managed-agents-2026-04-01` header for you, and multiagent needs no additional header.